**My `terraform apply` created the Managed Agents agent and environment, but nothing is running. Which resource starts a session?**

None does. The Anthropic Terraform provider (`anthropics/anthropic`, in beta) doesn't create Managed Agents sessions. Either your application starts a session, or a deployment starts one on its schedule; deployments have the type `anthropic_beta_deployment`.

Terraform's part is to hand over the IDs that a session needs. With an `anthropic_beta_agent` resource labelled `assistant` and an `anthropic_beta_environment` resource labelled `dev`, add these outputs:

```hcl
output "agent_id" { value = anthropic_beta_agent.assistant.id }
output "environment_id" { value = anthropic_beta_environment.dev.id }
```

Pass those two values to the application so that it can start sessions with the agent and environment that Terraform manages.